**Q: At my company, how we're supposed to sound mostly lives in the heads of a few long-timers, plus some documents here and there. Can Claude's Brand Voice plugin do anything about that?**

The marketplace listing for the Brand Voice plugin describes this situation under the heading "Getting Brand Guidelines Out of People's Heads." The problem it identifies is that brand knowledge sits with a few senior people and in scattered documents, where Claude cannot use it. The listing says Brand Voice pulls that knowledge together into guidelines Claude can act on, so that institutional knowledge stops being a bottleneck.